When a proposed trademark is meant for a foreign jurisdiction, local-law bars can come into play, such as Japan's phonetic similarity standards or translation-of-foreign-equivalents in the EU. A first-pass triage raises a flag that foreign analysis is needed in that case and goes no further on those bars. That is the stated limit of the `clearance` skill in the ip-legal plugin, published in Anthropic's claude-for-legal repository.